For people not attending in person, Anthropic announced livestreams of three developer events. Viewers needed to register, after which Anthropic would send details nearer the date. The dates were May 6 for San Francisco, 19 May for London and 10 June for Tokyo, and all three events belong to the Code with Claude series.